**If Anthropic's handling of a request seems inadequate**

Someone who asked Anthropic about personal data in its training data or in a Claude response, and who believes the request was not dealt with adequately, has a further step available outside the company. According to Anthropic's Privacy Center guidance for consumer plans such as Free, Pro and Max, that person has the right to lodge a complaint with their local supervisory authority.